An alert rule at an online pharmacy-supplies wholesaler is meant to fire when the reorder agent's scripts run too long. The developer wrote it as a trace query for script entries, and after a week it has matched nothing.

It never will. In a Claude Managed Agents session with async tools, a script has no OpenTelemetry span, so a trace of the session doesn't show the script as a timed entry. This holds even though OpenTelemetry spans are supported with async tools. (Managed Agents is in beta, with the header `managed-agents-2026-04-01`.)

The rule needs spans that exist. A call that the API runs has a span as a child of the turn span in which it runs, and a turn span covers one period of `running`. A call with no event has no span either.